A new session is the recommended place to begin a long MCP Task (an MCP call that stays open past the usual limit) on first-party Claude Managed Agents, which is in beta. Session age is the reason. After several days, a session can go idle with an error while the task is unfinished, and the result never reaches the waiting script. The cause of that failure is the session's reauthentication requirement.